**`role: "system"` messages in stored transcripts, sub-agents included**

Any `role: "system"` message appended mid-conversation on the Claude API must be saved with the transcript and included in every later request. The rule holds for plain ones and for turn-scoped ones that carry `clear_at`, and it extends to the transcripts of sub-agents. Such messages join the record that preserved thinking checks: on models like Claude Mythos 5.2, a `thinking` block is valid only if the conversation before it comes back the same, and a missing system message is a difference.